Two people at a pet-food subscription service need the same value: the identifier that lets their Claude support workspace be named in the policy of the company's encryption key. The operations manager prefers a browser, and the backend developer wants to fetch it in code.

The value is the workspace's compartment ID, which an AWS KMS key policy uses to limit the key to specific workspaces in Anthropic's customer-managed encryption key (CMEK) setup. Each of them has a route to it.

The manager opens the Data retention page in the Claude Console at https://platform.claude.com/data-controls/retention, selects the workspace from the dropdown menu at the top, and copies the Compartment ID shown under Encryption key. The developer calls the Get Workspace endpoint and reads the `compartment_id` field.

The ID then goes under `kms:EncryptionContext:anthropic:compartment_uuid` in the key policy, before the key is attached to that workspace.